An engineering lead at an insurance firm expects his document-review agent to run many more jobs next quarter, some lasting hours. He does not want to reconfigure it for every job or lose progress when one stops midway.

In Claude Managed Agents, he defines an agent (model, prompt, tools, guardrails) and an environment (the sandbox container, networking rules, and pre-installed packages) once, then runs many sessions against that same configuration as the workload grows. Each run is a session, which pairs the agent with the environment and gets its own isolated sandbox instance.

Long jobs are covered by what sessions keep. They persist their full event history, sandbox state, and outputs server-side, so long-running work can pause and resume cleanly, and he can trace any run step by step after the fact.